A web developer has his browser's storage panel open while signed in to console.anthropic.com. He sees entries with session-like names and very different expiry times, and he wants to know which of them relate to signing in.

These are Anthropic's authentication cookies. There are three, all first-party (from Anthropic rather than another company), and they apply to anthropic.com, claude.ai and console.anthropic.com:

- `sessionKey` lasts 1 month.
- `sessionKeyV2` lasts 1 hour.
- `activitySessionId` lasts 12 hours.

The similar names `sessionKey` and `sessionKeyV2` are easy to confuse, but they are separate cookies with separate lifespans: a month for the first and an hour for the second. All three are necessary cookies, the category that provides the basic functionality of Anthropic's Services, so he cannot refuse them through the privacy choices on Anthropic's websites.